**How to run component experiments on the agent-sdk-workshop support agent**

The customer-support breakout in Anthropic's agent-sdk-workshop repository suggests two changes to the agent's components. Both involve sub-agents, which are helper agents that take over part of the main agent's work. These steps try each change against a fixed set of requests.

1. Go to the repository root and start the breakout:

   ```bash
   ./workshop breakout customer-support
   ```

2. Get a baseline by sending the suggested test prompts and keeping the replies. The IDs refer to tickets in the mock support queue.
   - "Work through all open tickets in priority order."
   - "Triage T-1050. The customer sounds angry — be careful."
   - "Is T-1048 something I can fix or does it need engineering?"
   - "Draft a reply to T-1049 that's friendly but takes under 10 seconds to read."

3. Add the `verifier` sub-agent. Its job comes just before a reply is sent: it confirms that the facts in the reply match the customer's actual plan and history. Repeat the prompts and compare. T-1050, the billing complaint that looks like a duplicate charge but might not be, is a useful one to read closely because the right answer depends on the customer's account.

4. Remove the `writer` sub-agent, so that the main agent drafts replies directly. The question to answer is whether reply quality drops. The T-1049 prompt suits this comparison, since it asks for a drafted reply with a stated tone and reading time.

Making one change per run keeps it clear which component caused a difference in the replies.